**`x-claude-code-request-class`**

`x-claude-code-request-class` is a Claude Code gateway hint header that states what kind of request is being made. It accompanies every request while hint headers are on (v2.1.273 or later; by default only on direct Anthropic API connections, otherwise with `CLAUDE_CODE_GATEWAY_HINT_HEADERS=1`). Its values:

* `main`: a turn of the main conversation
* `subagent`: a turn of a subagent
* `workflow`: an agent running inside a workflow
* `compaction`: the summarization request that compacts a conversation
* `auxiliary`: side requests such as session titles, classifiers, and summaries